A grant-writing assistant for nonprofits sometimes gets ordinary handling from the Claude API. Its developer needs to separate two causes: the call never qualified for the reserved throughput, or it qualified but the allowance was spent.

Response headers tell these apart. When a Messages API request uses `service_tier="auto"` with a model covered by a Priority Tier commitment (prioritized capacity from an existing contract), the response carries headers like these:

```text
anthropic-priority-input-tokens-limit: 10000
anthropic-priority-input-tokens-remaining: 9618
anthropic-priority-input-tokens-reset: 2025-01-12T23:11:59Z
anthropic-priority-output-tokens-limit: 10000
anthropic-priority-output-tokens-remaining: 6000
anthropic-priority-output-tokens-reset: 2025-01-12T23:12:21Z
```

Input and output each get a `-limit`, `-remaining` and `-reset` header. Their presence shows the request was eligible for Priority Tier, even if it was over the limit, so presence alone does not prove priority handling. The tier actually assigned is in `usage.service_tier`. Logging both lets the developer classify each call. Service tiers are legacy, and new commitments are no longer sold.